**I'm the admin for our Claude API organization. How do I track usage and spending from code?**

The Usage and Cost API covers this. Released on August 18, 2025, it lets administrators monitor their organization's usage and cost data programmatically, so you can feed those figures into your own dashboard or reporting script.

A second release from the same day may help if your tooling also needs details about the organization itself: the Admin API gained an endpoint for retrieving organization information. Go to the Usage and Cost API for consumption and spending, and to that Admin API endpoint for the organization's information.